**Worked Example: One Pull Request Under Claude Ship**

Suppose a team has turned on all three agents of Claude Ship, Anthropic's product for automating GitHub pull requests, in one repository. A developer opens a pull request and moves on to other work.

*Review.* The team has chosen the standard level for this repo from the three that Code Review offers: quick, standard and deep. It has also written a `REVIEW.md` file to tune what gets flagged. Code Review uses multiple agents to search for bugs that can break production. In this case it posts one finding, ranked Important rather than Nit or Pre-existing, and in a few sentences the finding names the problem, the trigger and the fix.

*Fixes.* PR Steward (beta) can start on its own or only when a developer asks, and this team lets it start on its own. Working in the cloud while the developer is away, it acts on the finding. It would do the same with feedback from another review tool or a human reviewer. It also works on a failing check, and when the main branch changes it keeps the pull request up to date and works on the resulting merge conflict.

*Sign-off.* PR Steward is designed to leave approving and merging to the team, so the team follows Anthropic's advice and uses branch protection to require its approvals. The Claude Approvals (beta) policy settles who signs off. Such a policy can use team-defined classifiers to go beyond file paths, set how many people a change needs, require a person on sensitive code, and choose whether the author counts. Here the change touches sensitive code, so it waits for a person.